**Can someone show me the Docker Compose edits for sending our OAuth authorization server through a Claude Enterprise MCP tunnel?**

Two files change, and you change them on each host that runs the tunnel stack. In `config/mcp-proxy.yaml`, add the route under `routes`:

```yaml
routes:
  auth: https://sso.example.corp:8443
```

In `config/tunnel-client.yaml`, add the same name under `servers`:

```yaml
servers:
  - name: auth
```

Keep the existing entries for your MCP servers in both files. Choose the target address carefully, because a route exposes each path on its internal host and port to Claude and to any process that can reach the proxy. If you have an address that serves only the OAuth endpoints, route to that one.